`dropdown` and `form_field` are two interactive components of a Zoom Team Chat message card, described in the Zoom plugin's message card reference in Anthropic's knowledge-work-plugins repository. A `dropdown` is a select menu, and its options are objects with `text` and `value` placed in a `select_items` array. A `form_field` is a text input field, shown with `editable` set to `true`.

```javascript
{
  "type": "dropdown",
  "select_items": [
    { "text": "Option 1", "value": "opt1" },
    { "text": "Option 2", "value": "opt2" }
  ]
}
```

```javascript
{
  "type": "form_field",
  "editable": true,
  "text": "Enter your name"
}
```